The engineer behind a marathon results tracker likes a second lock on any door that depends on string matching. His GitHub Actions jobs reach the Claude API through a rule that recognizes his organization by the start of one long text value, and he wants an independent test of who owns the repository.

In Workload Identity Federation (WIF), that value is the `sub` claim of GitHub's identity token, which the federation rule matches with `subject_prefix` before issuing an Anthropic access token. The token also carries a separate `repository_owner` claim. Listing it under `claims` in the `match` block pins the owner explicitly:

```json
"match": {
  "subject_prefix": "repo:your-org/your-repo:ref:refs/heads/main",
  "audience": "https://api.anthropic.com",
  "claims": {
    "repository_owner": "your-org"
  }
}
```

This is a defense-in-depth check against edge cases in parsing `sub`. It names only the owner; the repository and branch in this rule still come from `subject_prefix`.